New repositories appear in Kenji's GitHub organization nearly every week, since his agency starts one for each client project. More than once, a developer has asked why Claude never commented on a pull request, and the answer was that nobody had picked that repository for review. Kenji keeps a calendar reminder to go through the list on Fridays.

The reminder is no longer needed with an option that the Claude Code 2.1.304 release added on October 19, 2026. In the Code Review admin settings, there is a choice to review every repository in a GitHub organization without selecting them one by one. It includes repositories that are added later, so next week's client project is covered too. The same release let Owners choose a review level (Quick, Standard or Deep) for the organization and give individual repositories their own.